A school's finance chair, Dmitri, watched a colleague type one goal figure into the Claude app and get back a full gift pyramid, a tier-by-tier breakdown of the gifts a campaign needs. He wants to know where the other numbers came from before he trusts them.

Claude fills in the pyramid with standard campaign math. Roughly a third of the goal comes from the top one or two gifts. The remainder tapers down through five or six tiers. At each level Claude applies a prospect-to-gift ratio of 3-to-1 or 4-to-1, meaning three or four qualified prospects for every gift the campaign expects to close. The ratios are rules of thumb for the sector rather than the school's own results. If Dmitri knows the school's real conversion rate from an earlier campaign, he can tell Claude and the prospect counts change accordingly.